Three administrators at a logistics company share the job of deciding how staff desktop apps reach Claude. They track edits in a shared spreadsheet that nobody remembers to update, so Omar cannot tell when the setup last changed.

What they are editing is the organization's Claude Desktop deployment configuration. An administrator creates or replaces it, and it tells members' desktop apps which inference provider to use and which desktop policies apply. Each creation or replacement is logged in the Compliance API activity feed as `claude_desktop_deployment_configuration_updated` (object `ClaudeDesktopDeploymentConfigurationUpdated`).

Omar can retire the spreadsheet and list those activities directly:

```
GET /v1/compliance/activities?activity_types[]=claude_desktop_deployment_configuration_updated
```

The records carry an `actor` and an optional `created_at`. He continues paging until `has_more` is `false`, since a page may hold fewer than `limit` activities while more remain.